Scorekeepers in a pub-quiz league total rounds with a Python script, and its author wrote a single loop hoping to see each fragment of Claude's answer. It printed only one object per turn. A streaming tool runner in the Claude Python SDK (beta) needs two loops: the outer one yields a stream for each turn, and the inner one yields that stream's events.

```python
client = anthropic.Anthropic()
runner = client.beta.messages.tool_runner(
    model="claude-opus-5-6",
    max_tokens=1024,
    tools=[calculate_sum],
    messages=[{"role": "user", "content": "Add rounds of 15 and 27 points."}],
    stream=True,
)

for message_stream in runner:
    for event in message_stream:
        print(event)
    print(message_stream.get_final_message())

print(runner.until_done())
```

`calculate_sum` is a function defined with the `@beta_tool` decorator, which the runner executes when Claude calls it. `get_final_message()` sits after the inner loop and returns the turn's accumulated message. The last line prints `runner.until_done()`.